SEP-2640, the Skills Extension proposal for the Model Context Protocol (MCP), created 2026-04-23 and now Final, defines three protocol methods for serving Agent Skills. Two are implemented by every server that declares the extension: `skills/list` enumerates the skills that the server serves, and `skills/get` returns one skill's entry by URI. The third, `resources/directory/read`, is optional and lists the direct children of a directory resource. Everything else in the extension uses protocol surface that MCP already provides.